`ANTHROPIC_API_KEY` and `ANTHROPIC_AUTH_TOKEN` are the two environment variables that supply a credential to the Anthropic SDK and the `ant` CLI for the Usage and Cost Analytics API (beta). The first holds a key and the second holds an access token. They aren't equal in priority: with both set, the SDK and the CLI use the key. Token-based calls therefore need `ANTHROPIC_AUTH_TOKEN` set and `ANTHROPIC_API_KEY` unset.